Among the models that can invoke your tools from code in a sandboxed container, a feature called programmatic tool calling, one is supported on the Claude API and nowhere else. That model is Claude Mythos Preview. It is absent from the feature's Messages API model lists for Microsoft Foundry (hosted on Anthropic), Claude Models on Google Cloud (Anthropic managed), and Claude Platform on AWS.